# Identifying the teammate in an idle event (TypeScript Agent SDK)

To learn which teammate an idle event concerns, hook code written with the TypeScript Agent SDK reads the string `teammate_name`. A neighboring string, `team_name`, contains the team name derived from the session, but code should not depend on it: v2.1.178 marked it deprecated, and its removal is announced. Both strings arrive with `hook_event_name: "TeammateIdle"`, in the type called `TeammateIdleHookInput`.

```typescript
function idleLabel(input: TeammateIdleHookInput): string {
  return input.teammate_name; // team_name is deprecated
}
```